**Why MCP release cycles overlap**

Implementers of the Model Context Protocol (MCP) need a regular horizon to plan against, and maintainers need to prepare next-release priorities while the current specification is still stabilizing. Pairing a six-month release interval with cycles that last eight months meets both needs, because the extra length lets roadmap planning run alongside stabilization. That reasoning comes from the Release Cycle Updates proposal, numbered SEP-3398, a Process SEP whose creation date is 2026-09-17 and whose acceptance date is 2026-10-14.